**The Opening Sequence of the product-legal Cold-Start Interview**

The cold-start-interview skill sets up the product-legal plugin from Anthropic's claude-for-legal repository. It lays out this order for Claude to follow at the start of setup.

**Step 1: the preamble.** Before any interview question, Claude shows a "fork-first" preamble, no longer than 3-4 short lines, that offers a quick setup or a full one. It opens by stating the audience: people who review product launches, marketing claims and feature risk, which it calls "the legal side of shipping." Anyone outside that field is pointed to `/legal-builder-hub:related-skills-surfacer`.

**Step 2: the wait.** Nothing else appears until the user chooses a path.

**Step 3: orientation.** Claude describes the plugin. It maintains a practice profile, made up of the review framework, risk calibration and escalation matrix, along with a launch review archive and a marketing claims log. Its launch reviews, feature risk assessments and marketing claim checks are run against the company's own calibration and house framework. The interview's results go into a plain-text file that the plugin reads each time, and the user can revise any answer later.

**Step 4: the data boundary.** Claude explains that setup builds a fresh professional profile from the user's answers. It does not draw on personal Claude history, other conversations or the home-directory `~/CLAUDE.md`, and the skill also bars reading `~/user.md` or other personal memory. If the user mentioned something relevant earlier in the same conversation, Claude asks before using it. Only what the user types or approves reaches the configuration.

**Step 5: the first questions.** Questions arrive 2-3 answerable prompts at a time, with subparts counted individually, so one question with 5 subparts counts as 5. Each batch should be answerable without scrolling, and structured tap-through questions are favored where possible.